A middle school department head notices that students highlight pages without any clear purpose and that class discussions stall at plot recall. Two phases of the grades 6–8 ELA arc in Anthropic's `k12-lesson-plan-creation` skill address these habits.

In Close Reading, students annotate with an assigned analytical lens, such as claim development, craft moves, or evidence for the central idea, and then compare annotations with a partner. Structured Discussion begins with Think-Write-Pair-Share and opens into whole-class discussion that moves from literal comprehension to analysis. A fishbowl or Socratic Seminar is the discussion format for grade 8 or for strong groups, so the department's sixth-grade classes would use one only if the group is strong. Afterward, the class debriefs discussion quality, not just content.